Elena, a QA lead, asks Claude Code to summarize recent commits, and issue keys like `PROJ-1234` keep appearing in the output. She wants to jump from such a key to its tracker page with one click.

She adds a `footerLinksRegexes` entry to her user settings, `~/.claude/settings.json`:

```json
{
  "footerLinksRegexes": [
    {
      "type": "regex",
      "pattern": "\\b(?<key>PROJ-\\d+)\\b",
      "url": "https://issues.example.com/browse/{key}",
      "label": "{key}"
    }
  ]
}
```

The named capture group `key` holds the matched issue key, and Claude Code fills `{key}` in both the `url` and the `label` with it. When `PROJ-1234` appears in a tool result or in Claude's reply, a badge reading `PROJ-1234` appears in the footer below the input box and links to `https://issues.example.com/browse/PROJ-1234`. The setting's scope is user or managed settings.